**Q: I accidentally dropped a plugin from several Claude Tag Bundles. Can I simply add it back with the API?**

Only under two conditions. The Claude Tag API (beta, Claude Enterprise only) can restore a removed plugin if your organization has no restriction on changes and the plugin still meets the conditions for adding plugins.

Meeting those conditions might mean clearing the plugin's `not_available` settings or its group settings, which can make it available to more members. Work in this order:

1. Note the current settings.
2. Clear the ones that block the addition.
3. Add the plugin back with Update Bundle Plugins.
4. Restore the settings after the plugin is back in every Bundle.